To search Outlook, Teams, SharePoint and OneDrive, Claude uses the M365 connector, where M365 stands for Microsoft 365. To work inside Word, Outlook, Excel and PowerPoint, Claude relies on add-ins. Anthropic's Claude Science product guide presents the add-ins and the connector together as one of the Claude surfaces available to life sciences teams, under the name Claude for Microsoft 365.